Sanjay rolls out Claude Desktop across an engineering department that signs in through a gateway run by Anthropic. He needs to know whether the centrally managed configuration reaches the Code tab, and what it depends on.

Claude Code 2.1.300 changed this. Claude Desktop's Code tab now applies managed settings when `forceLoginGatewayUrl` names an Anthropic-operated gateway that serves the session's hostname. Two conditions must hold together: the gateway named in `forceLoginGatewayUrl` is operated by Anthropic, and it serves the hostname of the session.

There is also a requirement at launch. That gateway must be reachable at start. Before the rollout, Sanjay confirms which gateway `forceLoginGatewayUrl` points to, that it serves the right hostname, and that his engineers' machines can reach it when they start up.